**Claude with Amazon Bedrock: an overview of the Claude Academy course**

Claude Academy, at academy.claude.com, offers a course titled "Claude with Amazon Bedrock". It opens with a course introduction that contains an overview of Claude models, and eight modules follow in this order: Working with the API, Prompt evaluations, Prompt engineering, Tool use, Retrieval Augmented Generation, Features of Claude, Model Context Protocol and Agents.

The first of these, Working with the API, begins with accessing the API and making a request. It moves on to multi-turn conversations, system prompts, temperature and streaming, and it finishes with controlling model output and structured data.

Two modules about prompts come next, and evaluation is taught before engineering. Prompt evaluations walks through a typical eval workflow, generating test datasets and running the eval, and then treats two kinds of grading, model-based and code-based. Prompt engineering has lessons on being clear and direct, being specific, structuring with XML tags and providing examples.

Quizzes appear throughout. The course has eight of them, and the eighth is the final assessment quiz, which comes after the Agents module. The course also has a completion badge.